**Sealed Safety Data after access removal**

Sealed Safety Data that Enterprise Frontier Safeguards (EFS, beta) placed in a customer-owned Amazon S3 bucket remains there after Anthropic's access has been removed. It leaves only when you delete it. Transcripts and Safety Cases behave differently: where the bucket holds them, its lifecycle rules go on expiring those files, and they do so until you change the rules. Removing access, which means removing the bucket's IAM roles, is not a way to clear the data.